**Briefing: Questions About the Synthesize Bio Plugin for Claude**

*What is Synthesize Bio?*
It is a plugin found in the Claude marketplace. With it, Claude can generate gene expression data from a "virtual human" and analyze that data, working from a prompt written in natural language.

*Where does the data come from?*
The data is generated by Synthesize Bio's Gene Expression Model, known as GEM. "Virtual human" is Synthesize Bio's term for the origin of these model-generated human expression profiles.

*How does Synthesize Bio say the data can be used?*
Its marketplace listing claims that a user can treat GEM's gene expression data just as if that user had carried out a laboratory experiment on human samples. The claim belongs to Synthesize Bio and should be attributed to it when repeated.

*Which tools does the plugin provide?*
There are six. In the order that the listing gives them, they are `resolve_sample_metadata`, `analyze_gene_expression`, `get_analysis_results`, `get_saved_analysis_report`, `annotate_genes` and `get_counts_data_url`.

*Does it handle more than one type of sequencing data?*
Yes. Both bulk RNA-seq and single-cell RNA-seq, two forms of RNA sequencing, are supported modalities.

*Where is more information available?*
Synthesize Bio points to https://www.synthesize.bio/ for further material on virtual humans and on GEM. The same address is where a user registers for an account.